# Four Common Slash Command Patterns Compared

A Claude Code slash command is a Markdown file whose prompt Claude carries out when the command is invoked. The command-development skill in Anthropic's plugin-dev plugin (repository anthropics/claude-plugins-official) offers four common patterns. They differ in their frontmatter, the YAML settings at the top of the file, and in how they bring context into the prompt. `allowed-tools` lists the tools a command may use, and `argument-hint` documents the expected arguments.

| Pattern | `argument-hint` | `allowed-tools` | Context supplied by |
|---|---|---|---|
| Review | none | `Read, Bash(git:*)` | ``!`git diff --name-only` `` |
| Testing | `[test-file]` | `Bash(npm:*)` | ``!`npm test $1` `` |
| Documentation | `[source-file]` | none | `@$1` |
| Workflow | `[pr-number]` | `Bash(gh:*), Read` | ``!`gh pr view $1` `` |

Three of the patterns use inline bash execution, written as an exclamation mark followed by a command in backticks. The Documentation Pattern instead uses `@`, which includes a file's contents. `$1` stands for the first argument the user types.

What each pattern asks of Claude also differs. The Review Pattern works from the list of changed files and wants specific feedback on each one, covering code quality and style, potential bugs or issues, test coverage, and documentation needs. The Testing Pattern runs the tests for one file and has Claude analyze the results and suggest fixes for failures. The Documentation Pattern requests function/class descriptions, parameter documentation, return value descriptions, usage examples, and edge cases and errors for the referenced file. The Workflow Pattern handles a pull request in four numbered steps: fetch the PR, review the changes, run checks, and approve or request changes.